A user who depends on a colleague's claude.ai project won't receive it through their own import, since only the importing user's data comes across; the project's creator has to import it. What does arrive is the user's own chats and projects, along with project instructions that stay inactive until the user reviews and accepts them. A name clash with an existing project is settled with "Keep separate" or "Merge into existing." These rules govern the import from Claude Enterprise into Claude Desktop on a third-party provider, known as Claude Desktop on 3P.